Plain retrieval over character-split code chunks gave the Claude Cookbook's contextual retrieval guide (September 13, 2024) its baseline RAG scores: 80.92%, 87.15% and 90.06% for finding the correct chunk in the top 5, 10 and 20 results (Pass@5, Pass@10, Pass@20). One change lifted those to 88.12%, 92.34% and 94.29%, the biggest step that any single technique delivered and one the guide describes as roughly 5-7 percentage points. That change was contextual embeddings, meaning each chunk receives document-level context before embedding.